**The `content` array of `user.custom_tool_result` (Amazon Bedrock, beta)**

In a `user.custom_tool_result` event sent to a Managed Agents session on Amazon Bedrock, `content` is an optional array of text, image, document and web search result blocks. An image block's `source` is base64 data, a URL (`type: "url"` with `url`), or a file (`type: "file"` with the `file_id` of a previously uploaded file). A document block's `source` has those three forms plus plain text, and the block also takes optional `title` and `context` fields.

```json
{
  "type": "user.custom_tool_result",
  "custom_tool_use_id": "<id of the agent.custom_tool_use event>",
  "content": [
    {"type": "image", "source": {"type": "url", "url": "https://example.com/chart.png"}}
  ]
}
```